**Getting ten minutes to show a prototype**

Marcus built a working prototype of delegated access for a Model Context Protocol (MCP) client that acts through a chain of agents. He would like people who work on MCP authorization to react to it live, and he was planning to join the meeting and hope for a gap.

The Auth IG Call of the MCP Authorization Interest Group is agenda-driven, so he should ask for a slot beforehand, which anyone may do. Ahead of each call, a facilitator opens an agenda thread in the `#auth-ig` Discord channel. Marcus replies there with three things: the topic, the ask (feedback, decision or awareness) and the time needed. His reply might read: "Topic: delegated access prototype. Ask: feedback. Time: 10 minutes." The facilitators then agree the agenda and distribute time slots before the call starts.